A beekeeping journal app on Claude Fable 5.1 shrinks season-long chats with its own code: the oldest turns become one paragraph, and the six newest turns are kept as they were. Those six still carry thinking blocks.

Summarizing older turns in place fails the Claude API's prefix check, because a thinking block passes only while everything before it is unchanged. The kept blocks now sit behind a rewritten past.

For compaction done on the client, one approach avoids the failure. The app discards the whole history and sends a single summary message plus the new user turn, and nothing else. No thinking blocks carry over, so there is nothing to fail the check. Claude Fable 5.1 then thinks afresh on the compacted conversation. Server-side compaction or context editing is the alternative for an app that does not need to write its own summary.